# Choosing a tool helper in the Anthropic TypeScript SDK

A runnable tool pairs a tool definition for Claude with a `run` function that the SDK's beta tool runner executes. The Anthropic TypeScript SDK has three beta helpers that build one. Each takes `name`, `inputSchema`, `description` and `run`, so the choice depends on how the input schema is written.

| How your schema is written | Helper | Import path |
|---|---|---|
| Zod | `betaZodTool` | `@anthropic-ai/sdk/helpers/beta/zod` |
| Any library implementing Standard Schema | `betaStandardSchemaTool` | `@anthropic-ai/sdk/helpers/beta/standard-schema` |
| Plain JSON Schema | `betaTool` | `@anthropic-ai/sdk/helpers/beta/json-schema` |

**The project already uses Zod.** Pick `betaZodTool` and pass a `z.object(...)` as `inputSchema`.

**The project uses Valibot, ArkType or Effect Schema.** These libraries implement Standard Schema, as Zod does, so `betaStandardSchemaTool` accepts them. When a schema does not implement `~standard.jsonSchema`, supply the `jsonSchema` option too. The same rule applies to `betaStandardSchemaOutputFormat`.

**The schema is already JSON Schema.** Pick `betaTool`. It infers the type of the `input` argument of `run` from the JSON Schema you supply.

Extra tool settings do not affect the choice. All three helpers accept every other field of the tool definition under its API name and send it as given:

```ts
import { betaZodTool } from '@anthropic-ai/sdk/helpers/beta/zod';

const weatherTool = betaZodTool({
  name: 'get_weather',
  inputSchema: z.object({ location: z.string() }),
  description: 'Get the current weather in a given location',
  strict: true,
  cache_control: { type: 'ephemeral' },
  run: async (input) => `The weather in ${input.location} is 72°F`,
});
```

Three other helpers place those fields differently. With `mcpTool`, `mcpTools` and `betaMemoryTool`, the other fields of the tool definition go in the last argument.